**If I set thinking_turns to 3, does that mean the last three turns that actually had thinking in them?**

It means the last three assistant turns, whether or not they contain thinking. This concerns the `keep` option of `clear_thinking_20251015`, the thinking block clearing strategy in the Claude API's context editing beta (header `context-management-2025-06-27`). Two kinds of turn count toward N that you might expect to be skipped: the assistant turn currently in progress, and turns with no thinking blocks at all. The following edit, shown as a Python dictionary, therefore covers the turn in progress plus the two before it:

```python
{
    "type": "clear_thinking_20251015",
    "keep": {"type": "thinking_turns", "value": 3},
}
```